**Managing Message Batches after submission in the Anthropic Python SDK**

The Message Batches API processes Claude Messages API requests asynchronously, so a batch keeps existing as an object after `client.messages.batches.create(...)` returns. The Python SDK provides methods on `client.messages.batches` to stop such a batch, to wait for it, and to enumerate batches.

Cancellation takes the batch ID and returns a batch object. The `processing_status` field on that returned object reads `"canceling"`:

```python
cancelled = client.messages.batches.cancel(message_batch.id)
print(f"Status: {cancelled.processing_status}")  # "canceling"
```

Waiting relies on the same field. A `while True` loop calls `client.messages.batches.retrieve(batch.id)`, leaves when `processing_status` equals `"ended"`, and otherwise pauses before the next check, for instance with `time.sleep(10)`.

Enumeration uses `list()`. The loop below prints an ID and a status for every batch:

```python
for batch in client.messages.batches.list(limit=20):
    print(batch.id, batch.processing_status)
```

Although the call passes `limit=20`, the loop visits batches on all pages. This behavior is called auto-pagination: when the return value of a `list()` call is iterated directly, the Python SDK moves from page to page on its own. It applies to any `list()` call in the SDK, and batches are one case of it.

The return value also has a `.data` attribute, which holds the items of the current page alone. A program that indexes into `.data` sees one page and misses the rest, so code that needs the complete set of batches iterates the `list()` result itself.